**Review: a proposed Claude Code sandbox setup on Linux**

The proposal turns on Bash sandboxing, in which the operating system restricts the shell commands Claude runs, and relies on the default list of hidden credential locations (Claude Code v2.1.341 or later). It reads:

```
1. export GITHUB_TOKEN before starting Claude Code
2. Set CLAUDE_CODE_SUBPROCESS_ENV_SCRUB
3. Pass ~/.aws to --add-dir
4. Claim: "Claude can't see any of our credentials"
```

**Line 1.** Sandboxed commands get Claude Code's environment by default, so the exported token is visible to them. The hidden list doesn't cover environment variables. Protecting one takes an entry that you add yourself.

**Line 2.** On Linux and WSL2, setting `CLAUDE_CODE_SUBPROCESS_ENV_SCRUB` can turn the whole hidden list off. Disabling filesystem isolation can have the same effect.

**Line 3.** Granting write access to a hidden location, whether by `--add-dir` or by `filesystem.allowWrite` in user settings, can make it readable. So can starting Claude Code inside the location or, on Linux and WSL2, creating or replacing the location after a command has started.

**Line 4.** The claim is too broad even with lines 1 to 3 removed. Credentials for npm, the GitHub CLI, Git over HTTPS, Docker, and Kubernetes are left readable because everyday commands need them. API keys saved in `~/.claude.json` and credentials stored elsewhere aren't covered, nor is the macOS Keychain or, on WSL2, the Windows profile. The list also binds sandboxed commands only: the Read tool, unsandboxed retries, hooks, and MCP servers, including those of a trusted repository, can still read the hidden paths.

**Requested change.** Drop line 3, and add the deny rule `Read(~/.aws/**)` to block the Read tool.